**Why data is not software**

Anthropic's June 2026 article "How Anthropic enables self-service data analytics with Claude" explains the difficulty of analytics agents by comparing them with coding agents, under the heading "Data is not software." The authors call the generative abilities of LLMs a double-edged sword, because the mechanisms that yield creative solutions can also hallucinate erroneous output.

Coding, in their account, has an open-ended solution space that rewards a model's creativity. Documentation and tests act as natural guardrails against hallucination. Analytics differs on both counts: there is often just one correct answer, drawn from one correct source, and no deterministic way of proving that it is correct.

This contrast accompanies the article's thesis that analytics accuracy is "a context and verification problem, not a code generation issue." For self-service agentic business analytics, the authors locate the complexity mainly in the ambiguity of the data. An agent has to map a user's question onto specific, up-to-date entities in the data model, and it has to know the correct way of working with them. When that mapping succeeds, the authors say, "the resulting execution and SQL becomes trivial."

The authors name three attributes of this mapping problem that account for an overwhelming majority of inaccurate responses:

1. Concept-to-entity ambiguity, in which the agent cannot pick the right fields for a question.
2. Data staleness, in which assets and agent knowledge fall out of date.
3. Retrieval failure, in which the agent does not find information that exists.